The Honeycomb plugin is listed in the Claude plugin marketplace on claude.com. It provides skills, agents and workflows for Honeycomb observability, and its listing names five areas of coverage: query patterns, production investigations, SLOs, OpenTelemetry instrumentation and Beeline migration. The plugin is designed to complement the Honeycomb MCP server.